When Claude is going to work on a delegated task and come back with a completed artifact, ambiguities about the user's objectives need settling first. In a chat that context would arrive one turn at a time, but delegation works differently. For that reason Claude Cowork opens most non-trivial tasks with a clarifying question or two. Those questions fill holes in Claude's understanding ahead of the work and should not be treated as friction.